A vending-machine operator manages its Anthropic alert URLs from two places: a Python notebook and an older shell script that builds HTTP requests by hand. Comparing them, a developer notices that the notebook sets no special headers and wonders whether the script can skip them too.

It can't. Organization webhooks are in beta on the Claude API, and each request that manages an endpoint must include the beta header:

```http
GET /v1/organizations/webhooks
anthropic-beta: webhooks-2026-10-07
```

The notebook works without extra code because the SDK adds the header itself, for example in the Python calls `client.beta.organization.webhooks.list()` and `client.beta.organization.webhooks.create()`. The CLI adds it as well. The hand-built script has to send it on every list, create, get, update, delete, and replace-secret request.